**Q: My agent read eight big documents early on. With tool-result clearing enabled on the Claude API, is the text of those files still in context later?**

Once clearing fires, older reads are gone unless they fall within the `keep` window. Tool-result clearing replaces the results of tool calls older than the last `keep` tool uses with placeholders. A file read outside that surviving window no longer has its content in context, although the record that the call happened remains.

Note that `keep` counts tool uses, not files. In the Claude Cookbook context engineering notebook's research agent, `search_files` and `record_finding` calls are counted in the sequence along with `read_file` calls. Clearing is meant for re-fetchable results, so a document that was dropped can be read again with another tool call.